A URL string is the whole proxy configuration when the Anthropic TypeScript SDK (`@anthropic-ai/sdk`) runs under Bun, a runtime it supports from version 1.0. There is no agent or HTTP client object to build first, unlike the Node.js and Deno setups. Put the address, such as `http://localhost:8888`, in `fetchOptions` under the name `proxy`.

```typescript
const client = new Anthropic({ fetchOptions: { proxy: "http://localhost:8888" } });
```